**Q: People keep asking whether they can type @ and grab a document from Box or Google Drive. Is there a setting in Claude Desktop on 3P?**

Set `mcpFileMentionsEnabled` to `true`, on Claude Desktop 20.12914.0 or later. Users can then type @ in a chat or a task and pick a file from their own Google Drive or Box. The key is off by default. The Enterprise Admin Console calls it **Let members add files with @**, and it has no effect in a HIPAA-ready organization.

Each service needs its own entry in `managedMcpServers`, your deployed MCP connectors: Box's own server, or Google's Drive server, which can also sit behind your gateway. Note that whatever a user types after @ reaches Google Drive or Box before the message is sent.